**Q: I'm done with a repo and want Claude Code to forget about it. Is there a command for that, and what exactly goes away?**

Run `claude purge` with the project's path:

```bash
claude purge ~/work/my-repo
```

The command deletes the state Claude Code holds for that one project:

- Transcripts and auto memory under `~/.claude/projects/`
- The per-session entries in `tasks/`, `debug/`, and `file-history/`
- The lines in `history.jsonl` for prompts typed in that project
- The project's entry in `~/.claude.json`, which covers trust, history, and MCP servers

Replace `~/work/my-repo` with your own path. Claude Code prints the full deletion plan and asks for confirmation before it removes anything. Before v2.1.288, the command was `claude project purge`.